Manual tool loops in the Claude API's Go SDK put the developer in charge of executing tools and returning results, and they fit a short list of needs. Those needs are a person's approval before a tool call, custom logging, and conditional execution. Async tools go further and require a manual loop, since the tool runner doesn't support them. Outside these cases, the recommended choice is the tool runner, `BetaToolRunner`, which is in beta and handles the loop automatically.